**Q: Size limits for Claude Managed Agents memory stores?**

There are three. A single memory, meaning one text document in a store, can be at most 100 kB, or about 25k tokens. A store holds up to 10,000 memories. A session can attach up to 8 stores.

The `cma-primitives.md` inventory in Anthropic's launch-your-agent repository recommends using many small, focused files and splitting content across multiple scoped stores. Its examples are per-user stores and a shared read-only store for reference material.